At checkout, a flower-delivery service cleans up messy typed addresses, thousands an hour, and validates each result against a postal database. It runs on Claude Opus 5.5, and both the wait and the bill feel too large for such a small job.

Claude Haiku 5.5 suits this profile: high volume, sensitivity to latency, and outputs that can be checked. On the GPQA Diamond benchmark at its default `medium` effort, Haiku 5.5 reached 85% accuracy, while Claude Opus 5.5 and Claude Sonnet 5.5 each reached 91%. Its cost per correct answer was about a twentieth of Opus 5.5's and about a tenth of Sonnet 5.5's. The accuracy is lower, and the postal lookup gives the service a check on each output. The developer should try Haiku 5.5 first and measure cost per validated address.